An IT technician, Marta, has a shelf of Macs of different ages. A team has asked for one on which an AI agent can control the desktop, and she needs to know which machines qualify and what to prepare.

The team's choice is MacOS-MCP, an MCP server from the Claude marketplace that bridges AI agents with macOS. Its minimum requirements give Marta four checks:

- The operating system must be macOS 12 or higher.
- Python must be version 3.11 or higher.
- The UV package manager must be installed, because MacOS-MCP uses UV to run its package in a managed Python environment.
- Accessibility permissions must be granted to the terminal or application running the MCP server.

A Mac still on macOS 11, or one with only Python 3.10, falls below the minimum. For the permissions, Marta first identifies which terminal or application will run the server.